Five outputs are required from the agent that builds the simulation in the Clinical Trial Forecast skill: a script (`simulate.py`), a results file (`results.json`), PNG figures (`figures/*.png`), a report chapter (`sim_report.md`) and a run log (`run_log.txt`). They sit alongside `params.json`, the parameter sheet, in one directory. The required keys for the results file are found in the sim_build instructions, while the list of five comes from the simulation brief, `prompts/sim_brief.md`, in the anthropics/life-sciences GitHub repository.